**Q: A colleague said the learning-output-style plugin has "two modes." What are they?**

When Anthropic's learning-output-style plugin is enabled, it adds instructions at the start of each session that encourage Claude to work in Learning Mode and Explanatory Mode. Learning Mode is the active part: Claude is encouraged to engage you by requesting meaningful code contributions at decision points. Explanatory Mode is the teaching commentary: Claude is encouraged to provide educational insights about implementation choices and about patterns in your codebase. The first gets you writing code, while the second explains the choices behind the code.